Three dynamic workflow runs in the same session can't each have 64 agents at once on a self-hosted Claude Managed Agents server with default settings, because 192 exceeds the session's shared ceiling of 128. That ceiling, covering all of one session's runs together, is `workflows.max_live_threads` (`CMA_WORKFLOWS__MAX_LIVE_THREADS`). The figure of 64 is the default for any single run, and it comes from `workflows.max_live_threads_per_run` (`CMA_WORKFLOWS__MAX_LIVE_THREADS_PER_RUN`).